Interview notes, tag lists, equipment registers, exports, documents or a written description can all serve as raw material about an industrial domain. Converting such material into a structured domain summary for Timebase Atlas, which its listing describes as a knowledge graph for industrial data, is the role of domain-analyst, a component of the Timebase Atlas plugin listed on the Claude marketplace.